Grab evaluated multiple AI models before choosing Claude, testing both technical capabilities and real-world business impact, according to Anthropic's case study. The team tracked how models performed on merchant engagement and retention, and it interviewed merchant partners about their experiences. Grab Product Manager Chris Collard reported the outcome: "We ran evaluations focused on our GrabMerchant AI Assistant use case, and Claude models demonstrated the best performance for our requirements." He did not name specific model versions in that quotation.